Marek finished a pilot at his insurance company and moved to a team that wasn't part of it. The administrator, Joanne, removed his pilot role and now wonders whether he can carry on with the combined chat-and-tasks experience because he's still signed in.

He can't rely on that removed role. On Claude Enterprise plans, access to the new unified Claude experience, which admin settings call Chat and Cowork unified, is checked on every request. Two admin actions take access away: removing the member's role, or turning the Chat and Cowork unified setting off.

Joanne should look at where Marek lands afterward. While the organization setting is on, everyone with the User, Admin, Owner or Primary Owner role has access, so keeping him out means placing him on a custom role with Chat and Cowork unified turned off.